A file edit, the end of a turn, and a commit or push made by Claude are three moments at which Claude Code can check Claude's work for vulnerabilities. The depth grows from one to the next: a quick match against risky calls that involves no model, then a model review in the background covering all of the turn's changes, then an agentic review that also reads the code around the change. These are the three layers of the security-guidance plugin.